People stop engaging with a team's reflection meetings when earlier action items are never followed up, and nothing changes when too many new ones are created, so 1-3 is the cap. Keeping the conversation on systems and processes rather than on individuals, and changing the format now and then so it does not go stale, round out the advice. All of it comes from the retrospective facilitation tips in the stakeholder-update skill, included in Anthropic's product-management plugin.